**A guard that lets everything through when it breaks**

Nikhil wrote a plugin check that vets commands before Claude runs them. On a freshly provisioned server, the check couldn't start. He saw one notice, and afterward commands kept going through in silence.

His check is a `PreToolUse` hook, copied by Claude Desktop to the host of an SSH remote session. A plugin's hooks aren't guaranteed to run on a host, and some sessions start without them. When a hook can't start there, the action goes ahead by default.

For a `PreToolUse` hook, the session shows this message the first time only:

`A hook of the "<plugin>" plugin gave no usable answer, so it didn't check this action.`

To have the action stopped instead, Nikhil needs to set things up as described in "Block the action when a hook fails."